# Worked Example: Connecting Go, C#, Java and Rust Services to Claude Platform on AWS

A company runs four backend services, each in a different language, and wants all of them to call Claude through Claude Platform on AWS, which is Anthropic-operated API access over AWS infrastructure. The deployment sets `AWS_REGION` and `ANTHROPIC_AWS_WORKSPACE_ID` for every service, since a region and a Claude workspace ID are both required. What remains is one dependency and one constructor per language.

**The Go service** fetches the main SDK module with `go get github.com/anthropics/anthropic-sdk-go/v2`. AWS support lives in the module's `aws` subpackage, imported under an alias:

```go
import anthropicaws "github.com/anthropics/anthropic-sdk-go/v2/aws"
```

Its client comes from `anthropicaws.NewClient(ctx, anthropicaws.ClientConfig{})`.

**The C# service** runs `dotnet add package Anthropic.Aws` and creates its client with `new AnthropicAwsClient()`.

**The Java service** already depends on `anthropic-java`. It adds `com.anthropic:anthropic-java-aws` next to it and pins both to the same version. Java plugs an AWS backend into the client builder:

```java
import com.anthropic.aws.backends.AwsBackend;

var client = AnthropicOkHttpClient.builder().backend(AwsBackend.fromEnv()).build();
```

**The Rust service** turns on a Cargo feature with `cargo add anthropic --features aws`, then builds the client:

```rust
let client = anthropic::platforms::aws::Client::from_env()?;
```

The four SDKs package AWS support in four ways: a subpackage in Go, a separate package in C#, a companion artifact in Java and a feature flag in Rust.